Cogent's Claude-based security platform brought response time to zero-day vulnerabilities down to 30 minutes, according to the Cogent case study on claude.com. Responding had previously taken days of manual investigation and coordination. The case study also credits the platform with shortening average investigation time from days to minutes. Cogent is a cybersecurity startup that builds agents for Fortune 1000 enterprises.